A PHP agent tried to refuse a tool call, yet the tool executed anyway. On the beta tool runner in Anthropic's PHP SDK, one cause is pushing just the assistant turn back into the conversation, which does not stop anything. Execution is blocked only when each of Claude's calls in that turn has its own `tool_result` in a following user turn. The complete take-over (denying a call from the loop) passes both turns to `$runner->pushMessages`:

```php
$runner->pushMessages(['role' => 'assistant', 'content' => $message->content], ['role' => 'user', 'content' => $toolResults])
```